# How the Pull Request Review Crew Divides Its Work

The pull request review crew lives in the `pr-review-crew/` folder of the anthropics/claude-quickstarts repository on GitHub. It is a group of Claude agents that reviews each pull request once it is ready for review, and it splits that review across five roles.

A bug hunting agent goes first and finds bugs. A verifier then proves each one with a failing test, which the crew's own code runs. A skeptic scores whether the bug is worth fixing, a patcher writes the fix, and a reviewer tries to break that fix.

The result on the pull request is a single comment. It carries a risk rating and a fix for each proven bug. Merging stays with a person: the crew never merges, and it never pushes to the author's branch.

Two further boundaries surround this work. The first concerns rules. The crew takes its settings from the base branch, which means a pull request cannot rewrite the rules that it will be judged by. The only test runner it uses is pytest, and the `--setup` option selects one of six setups, among them `cheap` and `thorough`.

The second boundary concerns execution. Each command that an agent runs, and each test that the crew's code runs, goes inside `bubblewrap`, a tool installed from the package manager, and there it has no network and no key. A Mac user needs either a Linux virtual machine or a container in which bubblewrap can make user namespaces. Docker's default profile blocks those namespaces.